**Claude Code's MCP discovery cache entries last 24 hours, right? Mine seem to be thrown out much sooner.**

That was the behavior before v2.1.238, when the default was 86400 seconds (24 hours) and the value had no cap. From v2.1.238 on, `MCP_DISCOVERY_CACHE_MAX_STALE_S`, the maximum age of a discovery-cache entry in seconds, defaults to 14400, or 4 hours. Claude Code caps it at 7 days.

If an entry is older than the maximum when Claude Code starts, it is discarded, and the server is connected at startup just as with the cache off. To get a 24-hour maximum back:

```bash
export MCP_DISCOVERY_CACHE_MAX_STALE_S=86400
claude
```